A two-person startup wants Claude to look things up in Google Cloud from their Slack channel. Noor, the technical founder, would rather not create anything new, so she plans to have Claude act as the default compute service account that her virtual machines already use.

When she connects a Google Cloud identity in Claude Tag's federated agent access, the relevant field is **Service account to act as**. It doesn't accept default compute or App Engine service accounts, which rules out her plan. The field is optional, so she has two other routes. She can enter a service account in this form:

```
<name>@<project>.iam.gserviceaccount.com
```

She can also leave the field empty, in which case Claude calls Google Cloud as the federated identity itself. Noor leaves it empty, since that avoids creating a service account.